**Upload succeeds, but listing and messages fail with 400**

*On our self-hosted Claude Managed Agents server I added the files beta to my upload call and got a file ID back. I thought the beta only mattered for uploading. Listing files now returns 400, and so does a message that references the file.*

The beta covers more than uploads. A self-hosted server answers with a `400` error whenever a request uploads, lists, reads, downloads or uses a file without `self-hosted-files-2026-12-09`. Add it to the list call and to the request that sends the message too. Apart from this beta, uploading works as it does on the hosted service. Keep the beta on requests to your own server only, because the hosted service refuses it. The Files API is in preview on self-hosted servers.